Wedding speeches from a toast-writing app sometimes end mid-anecdote, and the developer can't tell whether Claude was done or was cut off. He has started comparing word counts against an average.

The `stop_reason` field on every Claude API response settles it. `end_turn` means Claude finished its response naturally. `stop_sequence` means the output hit a custom stop sequence. `max_tokens` means it ran into the `max_tokens` limit set on the request, and the remedy is to increase that value or use streaming.

```typescript
const response = await client.messages.create({
  model: "claude-opus-5-6",
  max_tokens: 16000,
  messages: [{ role: "user", content: "Write a best man's speech for Tom." }],
});

if (response.stop_reason === "max_tokens") {
  console.log("Cut off: raise max_tokens or stream");
} else if (response.stop_reason === "stop_sequence") {
  console.log("Ended at a custom stop sequence");
} else if (response.stop_reason === "end_turn") {
  console.log("Complete");
}
```

This TypeScript SDK check replaces the word-count guess.